**Popups Design & Copy - Automations.app: do I need Poptin to use what it makes?**

Poptin is optional. The plugin's Claude marketplace listing gives two routes for the output: "Use the result with your popup builder or optionally prepare it for Poptin." If you already have a popup builder, you can take the result from Popups Design & Copy - Automations.app and use it there. If you prefer Poptin, the result can be prepared for it instead. The result in question is what the plugin generates from a website URL and brand kit: popup design, popup copy and mobile-ready HTML previews.